The admin for a hotel chain's regional division hears that headquarters is setting up company-wide control of Claude, and asks whether she will lose her own settings or whether headquarters will see into her organization. Under Claude Enterprise centralized management, where a parent organization manages company-wide settings at admin.claude.com, each organization keeps its own members, roles, and settings. Organization-level security controls stay local as well, such as IP allowlisting, tenant restrictions, and session duration. Holding a parent role doesn't grant access inside an organization by default. There is one point she should know: Compliance API keys created at the parent can read data across organizations. Anthropic described these boundaries when it announced centralized management as generally available on November 5, 2026.